# How Claude plugins load on chat, Cowork, and Claude Code

A Claude plugin is a folder of components, and one folder can be installed on three surfaces. Chat means conversations in claude.ai on the web, in the Claude desktop app, and in the mobile apps. Cowork means Cowork tasks in the desktop app. Claude Code covers the terminal, the IDE extensions, and the Code tab of the desktop app. Each surface loads its own subset of the folder, so a plugin may seem whole on one surface and incomplete on another.

An unsupported component has one of two outcomes. If the surface ignores it, the surface skips only that component. If the component can't be installed, the surface refuses the entire plugin.

The most portable components are skills, stored at `skills/<name>/SKILL.md`, which load on all three surfaces. Commands, stored at `commands/*.md`, also load everywhere, though they are used differently. Chat loads a command as a skill, and Claude applies it when it fits. A Cowork user runs it by typing `/plugin-name:command`.

Agents (`agents/*.md`) and hooks (`hooks/hooks.json`) form a middle group. Cowork and Claude Code load them. Chat ignores them, with one exception: a conversation with the unified Claude experience.

The last group works only in Claude Code, and it shows both outcomes. LSP servers, output styles, themes, and `settings` are ignored by chat and Cowork, so they don't block installation there. Executables in a top-level `bin/` directory are the stricter case. Claude Code loads them, but chat and Cowork can't install them and therefore reject the whole plugin.